Moody's Credit MCP lists Credit Analysis and Risk Management among its uses on the Claude marketplace. Under Credit Analysis, it gives access to comprehensive credit risk data and research so that users can assess creditworthiness and compare risk across issuers and instruments. Under Risk Management, it is used to monitor credit risk through forward-looking measures and scenario analysis.